# On-Call Runbook: Account-Level 400 Errors from the Claude Messages API

Use this runbook when calls to `POST /v1/messages` return HTTP 400 and the cause lies in the client version, the API key, the workspace's encryption key or the organization. Start by reading `error.details.error_code` from the response body.

## Claude Code codes

- `claude_code_version_too_old`: The Claude Code version that sent the request is older than the required minimum. That minimum can come from the requested model or from the organization. Update Claude Code and retry.
- `claude_code_key_creator_not_member`: The API key belongs to the Claude Code workspace, and the user who created it has stopped being a member of the organization or of that workspace. Check who created the key and whether they still hold both memberships.

## Customer-managed encryption key codes

These apply to workspaces that use a customer-managed encryption key.

- `cmek_key_disabled`: The key is disabled or revoked. Re-enable it, then retry.
- `cmek_key_network_blocked`: The network access controls of the key management service blocked the request to the key. The key may be healthy, so look at those controls instead of assuming the key is broken.

## Organization code

- `organization_on_hold`: Anthropic has disabled the organization for trust and safety reasons. Rule out billing as the explanation, because an organization disabled for billing or any other reason does not receive this code. If the error includes `appeal_url`, that is where the organization can appeal; the field is not always present.